**`C`, `G` and `T` prefixes in Claude Tag `sources` data**

A value like `C0456EFGH`, or one beginning with `G`, is Slack's identifier for a channel, while a value like `T0123ABCD` is Slack's identifier for the workspace that the channel is in. The beta Anthropic Terraform provider reports this pair as the read-only Strings `channel_id` and `workspace_id`. Within the `sources` attributes of `anthropic_beta_claude_tag_slack_channel`, which show the settings level behind each Claude Tag setting, both live in the `slack_grid_channel.slack` object, such as:

```text
sources.enabled.slack_grid_channel.slack
```